Smart Reports MCP is a Claude Enterprise feature that Anthropic announced in its Claude changelog on Dec 17, 2026, under the heading "Smart Reports MCP is now available in beta." The entry was labeled Beta, listed the product as Claude and the account type as Enterprise, and said the beta is for eligible Claude Enterprise organizations. The feature lets admins ask Claude in a chat how their organization uses Claude.